# Accounting for input tokens and cache loss: a CI agent

Suppose a continuous-integration agent uses `claude-opus-5-6` on the Claude Messages API. Its slow `run_tests` tool is async: the application returns `status: "running"` immediately, Claude calls the wait tool when it's idle, and the outcome arrives later as a late result. Four items belong in the estimate.

**The wait tool.** It sits in `tools` with the agent's other tools, and a token count includes it. Adding it changes `tools`, which invalidates the prompt cache, so the agent declares it on the first request. It also takes part in forced tool use, where the model and the thinking setting allow that: a `tool_choice` of `any` can select it, and one of `tool` can name it.

**Added text.** Token counting follows the same rules as a Messages request. The count covers the text that the API adds to results, plus any call that Claude still receives after a compaction summary.

**Results that never clear.** The context edit `clear_tool_uses_20250919` leaves async calls and all their results alone, including calls that have ended. Test logs returned through async calls can therefore keep the prompt over an `input_tokens` trigger, the default kind. In that state, each new ordinary result, such as a file read, can make the edit clear an older one, and every clearing invalidates the cache. Setting `clear_at_least` makes clearing happen in larger batches.

**Idle time.** A wait that runs longer than the cache's lifetime loses the cache. Before it expires, the agent sends the request that Claude answered with the wait call once more, this time with `max_tokens: 0`. Some requests can't use `max_tokens: 0`, so the team confirms that its requests qualify before counting on this.